**The "Search workspaces" button**

"Search workspaces" is a button on the Anthropic Console's "Session not found" page, and it locates a Claude Managed Agents session that lives in a different workspace than the link named. A person reaches that page by opening a trace link of the form `https://platform.claude.com/workspaces/default/agents/sessions/{session_id}` for a session that belongs to another workspace. The button has to be clicked, because the Console does not redirect automatically. Putting the real workspace ID in place of `default` makes the link correct from the start.